**Q: So any slow tool call benefits from Claude's async tools, correct?**

Not quite, because slowness alone isn't enough. Anthropic names three good uses for async tools: running tests, analyzing large datasets, and searching across many documents. It attaches a condition to all of them, which is that Claude must have other work to do while the tool calls run. Async tools let your application tell Claude that a result will arrive later so that it can move on to something else. Anthropic's own example pairs a 20-minute test suite with unrelated release notes, which gives Claude a second job to do during the wait.